A nonprofit's grant writer has a proposal he has polished for weeks. He wants Claude to tighten it, but he won't accept a revision until he has seen exactly how it differs from his draft.

If the proposal is stored in Box, Box's interactive connector gives him that check. Interactive connectors bring a connected tool's interface into Claude, and Anthropic described the Box one on November 10, 2026: a user can open a Box file beside the chat, ask Claude to revise it, and compare the versions side by side before keeping the changes.

The writer connects Box from Claude's directory and opens the proposal next to his conversation. He asks Claude for the revision, reads the two versions side by side, and only then decides whether to keep the changes.